**Q: I keep hearing about MCP and honestly don't know where to begin. I'm already taking the Claude Academy course on Google Cloud. Will it get to that?**

It will. MCP stands for Model Context Protocol, and the seventh module of "Claude on Google Cloud" carries that name. It opens with "Introducing MCP", "MCP clients" and "Project setup". You then get lessons on defining tools with MCP, the server inspector and implementing a client. Resources take two lessons, "Defining resources" and "Accessing resources", and prompts take two more, "Defining prompts" and "Prompts in the client". An "MCP review" lesson and the "Quiz on Model Context Protocol" complete the module.